**Trying to deny a Connector Request that was approved**

Once a Connector Request for a directory connector is `approved` and nobody is waiting on it, a denial is rejected. An administrator whose goal is to stop members from asking for that connector again should set a Connector Request Block rather than deny. The rejected call to Deny Connector Request, `POST /v1/organizations/connector_requests/{directory_connector_id}/deny`, returns HTTP `400` with the error code `connector_request_approved`. This Claude API endpoint belongs to the beta Connectors API for Claude Enterprise organizations, which Claude Platform (Claude Console) organizations and organizations with HIPAA readiness enabled cannot use.